**Can one `MessageCreateParams` import serve both regular and beta Claude calls in Java?**

*I've written Java for years, so I assumed a request class is a request class. I want one helper that builds params for every call.*

The Claude API Java SDK defines two different classes named `MessageCreateParams`, one per endpoint family, so a single import won't cover both. Choose by the client path you call. `client.messages()` takes the class from `com.anthropic.models.messages`, and `client.beta().messages()` takes the class from `com.anthropic.models.beta.messages`.

```java
// In a file that calls client.messages()
import com.anthropic.models.messages.MessageCreateParams;
```

```java
// In a file that calls client.beta().messages()
import com.anthropic.models.beta.messages.MessageCreateParams;
```

Because the simple names are identical, check the package in the import line whenever you write or move a call.